**No thinking block because the request never asked for thinking**

If a Claude API response lacks a thinking block, one cause to rule out is the model's default. Not every Claude model reasons unprompted. Claude 5 and later models do think by default, but some other models leave the feature off, and a plain request to one of them returns only the answer. Turning it on for such a model takes an explicit setting in the request, the `thinking` parameter.